In `modernize-verify`, the command of Claude Code's code-modernization plugin that judges whether modernized code behaves like the legacy, the verdict is computed by a script and not by Claude. The script applies fixed rules, which are written into its output, and it counts tests only from files it parses itself. Claude is accordingly told to keep the result file or raw log of every test run and every canary run (a run against deliberately broken code) and never to type a count into `test-runs.json`.